A freelance web designer installs Claude Code on her Windows desktop, and the script stops. The error beneath the failure mentions no locked file and nothing about TLS or certificates, so she is unsure whether to dig into her router or simply try again.

The headline message decides it. With `Failed to get latest version`, she should run a network connectivity check against `downloads.claude.ai`, fix whatever it reveals, and then repeat the install. With `Failed to get manifest` or `Failed to download binary`, there is no investigation step, and she just runs the install command a second time.

This shortcut applies only when the cause is neither `The process cannot access the file` nor a TLS error, since those have their own fixes. Should the identical specific error return, she should report the problem.